A documentary studio's research assistant, built on the Claude API, is about to move to a different Claude model. Its code has a branch for each kind of refused request that the old setup happened to produce during testing, and each branch does whatever seemed sensible at the time. The lead developer wonders whether the branches are still complete and correct.

Those kinds are values of the refusal category, which classifies a refusal. For every value, Anthropic's reference states what the value covers, which models return it, and how a developer should handle it.

That gives her a better basis than old test logs. She goes through the category values, marks the ones that the new model returns, and checks that the code has a branch for each. Then she compares what every branch does with the handling given for its value and rewrites the ones that were guesses.